A marina's berth-reservation agent has an opening request to the Claude API that works. Its developer is unsure where the later requests go, and whether the tool descriptions can be sent once and dropped afterwards.

Anthropic's tool-using agent tutorial shows the layout for a hand-written agentic loop in Python, meaning a loop that runs tools until no more are requested. One `client.messages.create` call comes before the `while`, and a second closes each iteration and reassigns `response`:

```python
response = client.messages.create(
    model="claude-opus-5-6",
    max_tokens=1024,
    tools=tools,
    messages=messages,
)

while response.stop_reason == "tool_use":
    # run tools and append to messages here
    response = client.messages.create(
        model="claude-opus-5-6",
        max_tokens=1024,
        tools=tools,
        messages=messages,
    )
```

Both calls pass the same model, `max_tokens=1024`, the `tools` array and the `messages` list, so the tool definitions travel with every request. Reassigning `response` lets the condition check the newest `stop_reason`.